A logician following an automated proof attempt is surprised that the main claim was marked proved in the same round the proof first appeared, before the checkers had reported. It looks premature to him.

The timing is what the math-proof plugin's siege skill (`/math-proof:siege`) asks for. Its judge sub-agent is told to record the goal's settled status in the very round whose result files first contain the complete written proof. In that same step the judge composes verify queries, which have workers check the proof. When their answers return, the `[GOAL]` ledger line they certify already has a number to cite.

New lines are numbered on from the last entry of `DIR/ledger.md`, where DIR is the run directory, in file order. If the ledger ends at entry 23, the second new line is entry 25. Should a verify query find a gap, the PROVED line is retracted.